During a test, a university systems administrator revokes a colleague's sessions in Entra and expects Claude to lose access to that mailbox within minutes. On most machines it does, but one lab computer keeps reading mail well after the revocation.

The app version on that computer is the thing to check. The local Microsoft 365 connector, the server built into Claude Desktop on 3P that calls Microsoft Graph from the device, gets fast revocation from the `continuousAccessEvaluation` field on its entry, which defaults to `enabled`. That field requires Claude Desktop 1.49585.0 or later. An earlier version ignores it and requests standard one-hour tokens, so revocation takes effect only when the current token expires. Updating the lab computer to 1.49585.0 or later makes the app honor the field.